Monday morning, a QA manager finds that Friday's resilience test failed, and nobody on the team can say why. Opinions are circulating in chat, but she wants evidence. The test ran in Steadybit, the chaos engineering platform, so she turns to Claude with the Steadybit connector. Claude can review the past execution step by step, read its execution logs, and query the metrics recorded during the run. It can also pull reliability advice and a service risk report for the service involved. The connector's listing says a user can ask why an experiment failed and get "an analysis grounded in the actual run data, not guesswork," which is the question she types.